**Q: How do I cut off an agent's use of someone's stored credentials? I was going to retire the API key that created their vault.**

Retiring that key won't do it. In Claude Managed Agents (beta, header `managed-agents-2026-04-01`), vaults (an end user's collection of third-party credentials) and the credentials inside them are scoped to the workspace. Any API key that has access to the workspace can reference them when creating a session, no matter which key created them.

The way to revoke access is deletion: delete the credential, or delete the whole vault. Keep the workspace scope in mind when you hand out keys too, since each key with workspace access can start sessions that use those vaults.